An editor at a brokerage's research desk is tired of AI drafts that ramble for pages and decorate headings with little icons. The writing guidelines in the S&P Global plugin's earnings-preview-single skill rule out both habits. Emojis are banned everywhere in the report, on the grounds that it is a professional research document. Length is targeted at 4-5 printed pages, and Claude is told that "Every sentence must carry weight." Bullets replace paragraphs wherever possible, and a section that feels long should be cut. For tone, the skill asks for sell-side equity research style, which it describes as analytical, direct and data-driven. A draft that follows these rules reaches the editor short, mostly bulleted and free of emojis.